A gym manager types a single line, "write me some emails for members," and wonders why he gets questions back before any copy. He is using the Marketing plugin from Anthropic's knowledge-work-plugins repository, and its email-sequence skill tells Claude to gather certain inputs and to ask before proceeding if they aren't provided. Three of them describe the job itself. The sequence type is the kind of series, such as re-engagement. The goal is what the series should achieve, for example activating new users, converting leads to customers, reducing churn, driving event attendance or upselling to a higher tier. The audience is who receives it, what stage they are at, and segmentation details such as role, industry, behavior triggers and lifecycle stage. He can supply all three upfront: re-engagement, reduce churn, members who stopped attending.